Flagging material variances on an income statement requires the data and the statement to exist first. That is the order that Claude is told to follow: collect the financial data, build the income statement, and then go through every line item, calculating its variance and flagging the material ones. These are the first three steps in the workflow of `financial-statements`, a skill in the finance plugin that Anthropic publishes on GitHub in `knowledge-work-plugins`.